Forward proxy setup comes first when a network has such a proxy and an engineer is installing a Claude Enterprise MCP tunnel with Docker Compose. There are two exceptions: it was already done for this install, or the engineer is following "Add a host," which puts one more host beside a running install by copying the first host's files. Images built for a forward proxy on a release different from the one being verified must be built again on the verified release.